**The `properties=` parameter: contact and company defaults**

`properties=` names the properties to return in a HubSpot CRM request; when it is left out, only default properties come back. The hubspot-api skill reference in Anthropic's claude-tag-plugins repository treats those defaults as a starting point and advises always passing `properties=` explicitly in real usage. Note that the modification date is `lastmodifieddate` on contacts but `hs_lastmodifieddate` on companies.

```
contacts:  hs_object_id, createdate, lastmodifieddate, email, firstname, lastname
companies: hs_object_id, createdate, hs_lastmodifieddate, name, domain
```